An academic advisor at a community college keeps a messy list of tips for students who ask about chatbots: check the answers, decide what to hand off, explain what you want, be responsible. He would like one organized model that students can remember instead of his scattered notes.

The Claude Academy course AI Fluency for students gives him one to point to. It takes the 4D Framework and applies it to student life. The name comes from its four parts, each starting with D: Delegation, Description, Discernment, and Diligence. By the end of the course, a learner should be able to apply all four to their own interactions with AI as a student. The advisor can recommend the course by name and use the same four words when he talks with students afterward.